# Worked Example: Filling a Market Sizing Slide

Suppose a user gives Claude an investment banking template and an Excel workbook. One slide holds a yellow instruction box describing a table of market size estimates, a data area reading "[Insert data here]", and space for a chart. The steps below apply the pitch-deck skill from the Pitch Agent plugin in Anthropic's financial-services GitHub repository.

**Reading the template.** The skill's principle is "The placeholder tells you WHAT to create, not HOW to format it." The colored instruction box is therefore removed or reformatted, its table description becomes an actual table object with rows and columns, the bracketed text becomes cleanly formatted data, and body text ends up dark on a light background.

**Choosing the numbers.** Imagine that the workbook and a report found by web search give different market sizes. Data explicitly provided in the task files comes first, so Claude uses the workbook figure. It documents the discrepancy explicitly and adds a footnote explaining the choice of data source. If any web-searched figure appears on the slide, Claude flags that to the user.

**Laying out the table.** The column of research firm names is text, so header and cells are left-aligned. The market size column is numeric, so it is right-aligned or center-aligned, with a header that matches. The table fills the designated section width completely.

**Placing the chart.** In the workbook, Claude selects only the chart object before copying, which keeps the underlying data off the slide. If the pasted chart comes out tiny, it is resized to fill its designated area.